The Compliance API Activity Feed, read with `GET /v1/compliance/activities`, carries Security posture activities alongside an organization's other activity types. Their `type` is `org_security_control_attestation_updated`, and each one records a change to an attestation, a person's recorded statement about a security control. An integration that already ingests the whole feed is receiving these activities today. The one condition is that its requests carry no `activity_types[]` filter that leaves them out.